# Runbook: shipping a PHP service and its CLI scripts on Claude API version 2026-10-21

This runbook covers a PHP service built on the `anthropic-ai/sdk` package, plus shell scripts that call Anthropic's `ant` command-line tool. Both start on API version `2023-06-01`. Work through the three stages in order.

## Stage 1: switch versions

- [ ] Upgrade the PHP SDK to 1.0.0, its first release on `2026-10-21`:

  ```bash
  composer require "anthropic-ai/sdk"
  ```

  Running `composer update` by itself is not enough, since it stays inside the version constraint the project already has.
- [ ] Upgrade `ant` to 2.0.0, the first CLI release on `2026-10-21`. Machines that get it from Homebrew or from the release downloads use the same command or download as before.
- [ ] On machines that use `go install`, edit the path. Go requires a module at major version 2 or later to carry that version at the end of its path, so the CLI module is now `github.com/anthropics/anthropic-cli/v2`:

  ```bash
  go install 'github.com/anthropics/anthropic-cli/v2/cmd/ant@latest'
  ```
- [ ] Search setup scripts for `github.com/anthropics/anthropic-cli/cmd/ant@latest`. That older path still succeeds, prints no error or warning, and delivers the latest v1 release.

Hold the release at this point. The version switch goes out together with the fixes from stage 2.

## Stage 2: update the code

- [ ] Review the breaking changes in `2026-10-21` and fix each one that affects the service or the scripts.
- [ ] Make the code changes that the new SDK and CLI versions need themselves.

## Stage 3: test, then release

- [ ] Test the integration against `2026-10-21`.
- [ ] Release the upgraded packages and the code fixes as one change.